**Q: Where do the settings for a Claude Agent SDK agent live? I assumed tools, permissions and the system prompt each had their own setup call.**

They don't need separate calls. All three are fields on one options object that you pass to `query`, the function that starts the agent loop. In Python that object is `ClaudeAgentOptions(...)`, and in TypeScript it is the `options` object inside the argument to `query`. This Python example sets pre-approved tools, the permission mode and the system prompt together:

```python
from claude_agent_sdk import ClaudeAgentOptions

options = ClaudeAgentOptions(
    allowed_tools=["Read", "Glob"],
    permission_mode="acceptEdits",
    system_prompt="You are a senior Python developer. Always follow PEP 8 style guidelines.",
)
```

To change how the agent behaves, edit or add fields on that same object.